# How to pre-resize an image so Claude's pixel coordinates need no conversion (Python)

The coordinates Claude returns for boxes and points refer to the image it processes, after any resizing. The most reliable approach with the Claude API is to resize before uploading, so your file and the processed image are identical.

**1. Look up the model's resolution tier.** Standard-tier models use `max_edge=1568, max_tokens=1568`, the defaults below. High-resolution-tier models use `max_edge=2576, max_tokens=4784`.

**2. Compute the target size** with Anthropic's reference helper. One visual token covers a 28x28 pixel patch.

```python
import math

def count_image_tokens(width, height):
    return math.ceil(width / 28) * math.ceil(height / 28)

def resized_size(width, height, max_edge=1568, max_tokens=1568):
    def fits(w, h):
        return (
            math.ceil(w / 28) * 28 <= max_edge
            and math.ceil(h / 28) * 28 <= max_edge
            and count_image_tokens(w, h) <= max_tokens
        )

    if fits(width, height):
        return (width, height)
    if height > width:
        resized_h, resized_w = resized_size(height, width, max_edge, max_tokens)
        return (resized_w, resized_h)

    aspect_ratio = width / height
    lo, hi = 1, width
    while lo + 1 < hi:
        mid = (lo + hi) // 2
        if fits(mid, max(round(mid / aspect_ratio), 1)):
            lo = mid
        else:
            hi = mid
    return (lo, max(round(lo / aspect_ratio), 1))

print(resized_size(1075, 1520))  # (924, 1307)
```

An image within the limits keeps its dimensions. Otherwise a binary search along the long edge finds the largest size that fits at the same aspect ratio. The result is the size before padding.

**3. Apply it.** With Pillow on the standard tier, call `image.resize(resized_size(*image.size))`.

**4. Send it unpadded.** Claude adds the padding on the bottom and right edges, which leaves the coordinate origin where it was.

**5. Request pixel coordinates explicitly**, for example: "Return the click point for the Submit button as `[x, y]` in pixel coordinates."

**6. Use the answer as is** against the image you sent. To normalize, divide by the sent image's width and height, never by the original or padded dimensions.